# Effective spend limits in the Claude API

A spend limit caps what an organization member can spend in a period. The limit that ends up governing a member is that member's effective spend limit. The Claude API reports it through List Effective Spend Limits, `GET /v1/organizations/spend_limits/effective`, which also gives each member's spend so far in the current period. Only Claude Enterprise organizations can use this endpoint; Claude Console organizations are not supported.

The unit of the report is a (member, period) pair. A member who resolves both a daily and a monthly limit occupies two rows. Each row names in `source` the scope from which its limit was inherited.

The response body holds `next_page` and a `data` array of SpendSummary objects. A SpendSummary has nine fields: `actor`, `amount`, `auto_raise`, `currency`, `period`, `period_to_date_spend`, `scope`, `source` and `spend_limit_id`. Money values share one unit. `currency` is the ISO 4217 code of the organization's billing currency, and `amount` and `period_to_date_spend` are both counted in its minor unit. When a limit applies, `amount` is a non-negative integer written as a decimal string, so `"50000"` in USD means $500.00.

Both `scope` and `source` take one of seven types:

| `type` | Identifying field |
|---|---|
| `user` | `user_id` |
| `seat_tier` | `seat_tier` |
| `rbac_group` | `rbac_group_id` |
| `organization_service` | `service` |
| `organization` | none |
| `workspace` | `workspace_id` |
| `usage_tier` | none |

Two of these types describe Claude Console organizations. `workspace` selects one workspace of such an organization. `usage_tier` is the read-only monthly cap that Anthropic derives from the organization's usage tier, or a higher cap that Anthropic granted. That cap's `created_at` and `updated_at` both record when the organization was created, which means its `amount` may move without `updated_at` moving.